**Q: Halfway through a Claude API conversation, my harness drops tools that look unneeded and adds them back later. Clever, or a mistake?**

Usually a mistake. Editing `tools` or `system` in a running conversation restarts the prompt cache. On models that run the preserved-thinking check, which compares the conversation as sent, the edit also invalidates the thinking blocks already in the history.

The form that stays valid is to declare the tools at the start of the conversation and mark the rarely used ones with `defer_loading`. Tool search then loads their definitions only when they are needed, and your `tools` list never changes. This pays off once schemas run past roughly 10K tokens. Below that size, the search step is overhead.